Removing a required lifecycle rule and adding an expiry rule of your own are both changes to avoid on the Amazon S3 bucket that stores Safety Cases, Transcripts and responses for Enterprise Frontier Safeguards (beta). Leave the lifecycle rules of this Case bucket unedited. With a required rule missing or an extra expiry rule present, the bucket won't pass verification: the failure appears at **Test setup** or in a check that comes later.